Who actually downloads the page when Claude reads a URL through the Claude API? Anthropic's API does, inside the same request, and it adds the content to the conversation without any help or `tool_result` from the calling application. The download is delayed in one case only: a group of parallel tool calls that also includes one of the application's own client tools. There the API waits for those tools' `tool_result` blocks before fetching. This arrangement is what makes web fetch a server tool.